For a faster comprehensive review of a pull request, a user can ask for all review agents to start simultaneously, with their results coming back together. The request is written `/pr-review-toolkit:review-pr all parallel`. Interactive review is well served by the alternative, sequential launching, where one agent finishes its report before the next runs and findings are easier to act on. Both launch approaches belong to the `review-pr` command of the PR Review Toolkit plugin.